A bootcamp instructor finds that students glaze over when he explains in words why a point on a resized screenshot is not the same point on the original. He wants something small they can run and look at.

The localization demo in Anthropic's computer-use-best-practices quickstart (claude-quickstarts repository) is a minimal starter for click-style localization, which means finding where to click for a described target. It is meant to make the resize/rescale pipeline concrete.

```bash
python -m uvicorn dev_ui.localization_demo.server:app --reload --port 8001
# open http://127.0.0.1:8001
```

A student uploads any image and types a description such as "the blue Submit button". The page then shows the original and the resized image side by side, each with a marker, so both coordinate spaces are visible at once. The whole flow is about 100 lines in `dev_ui/localization_demo/server.py`.